Executive names recalled from training data will be stale, warns the IB/M&A reference of S&P Global's tear-sheet skill, and none of the S&P Global tools supplies executive data to use in their place. The reference, `ib-ma.md` in anthropics/financial-services, points to Data Integrity Rule 10 on this gap. Its conclusion is that the company profile built for bankers must leave out any Management Team table.